`client.files` has a matching form in each Anthropic SDK as the stable namespace of the Claude Files API: `client.Files` in C# and Go, `client.files()` in Java and Rust, and `$client->files` in PHP. When migrating off `files-api-2025-04-14`, it replaces `client.beta.files` (`client.Beta.Files`, `client.beta().files()`, `$client->beta->files`). Staying on the beta namespace works for migration only with releases that no longer send the header, such as Python 1.2.0 and later, because earlier releases send it even when you pass no beta names. In Python:

```python
client = anthropic.Anthropic()
files = client.files.list()
print(files)
```